**Why an upload URL for Claude needs 20 or 75 minutes**

A large file that Claude uploads to an MCP connector can reach the connector's storage as late as 20 minutes after the server answered the first tool call, and as late as 75 minutes when the answer listed several targets. Those two figures set the minimum lifetime of each upload target URL that a server returns under the experimental MCP extension `io.modelcontextprotocol/files`. The count starts when the server returns the URL.